**Q: How do I keep my latest screenshots when the Claude API summarizes the conversation?**

Set `pause_after_compaction`. Server-side compaction is a beta feature of the Claude API that summarizes the conversation automatically when input tokens pass a trigger threshold. Setting `pause_after_compaction` lets you attach the most recent messages, including screenshots, across compaction events. Anthropic describes this option in its May 13, 2026 article "Best practices for computer and browser use with Claude". It fits the article's general approach to compaction for computer use agents, which is to keep a few recent screenshots alongside the summary so the agent can see what it is currently looking at.